After rating each speed change singly, the team behind a bike-repair troubleshooting chat on the Claude API needs to decide which groups to test. Trying every mix is beyond their budget, and one engineer's draft pairs a message thread with a change that threads exclude.

A measured latency search builds its combinations, the sets of changes switched on together, in a short ladder:

1. Every change off.
2. Every kept change on, except trades, which are kept changes that cost quality or money.
3. That set plus, in turn, each trade and each "can't tell" change still in play, meaning one within the noise whose point estimate is favorable.

Changes that cannot run together go into alternative combinations and never share one. The message thread, which stops re-sending the conversation, gets one combination, and the change it excludes gets another.